**`NODE_EXTRA_CA_CERTS` and `NODE_TLS_REJECT_UNAUTHORIZED` with the MCP Inspector**

`NODE_EXTRA_CA_CERTS` is a Node variable naming a PEM file of extra CA certificates, or the self-signed certificate itself, to trust in addition to Node's bundled ones. It is read once at startup and is the preferred way to connect the MCP Inspector to a server with a self-signed or private certificate. `NODE_TLS_REJECT_UNAUTHORIZED=0` disables certificate verification for every TLS connection the process makes, OAuth servers included, so it is for local development only.

```bash
NODE_EXTRA_CA_CERTS=./server-cert.pem mcp-inspector --web
```